**Dropping the Files beta header in a Go or .NET project**

To stop sending `files-api-2025-04-14` while keeping calls in the beta namespace, a Go project needs Anthropic Go SDK 1.68.0 or later, and a C# project needs C# SDK 12.44.0 or later. Older releases send the header from that namespace even when no betas are named. Both languages use capitalized names: betas go in `Betas`, the beta namespace is `client.Beta.Files`, and ordinary Files API calls belong in the stable `client.Files`.